**Q:** First week with Claude Managed Agents. If I start a session, does Claude just get every capability Anthropic offers, or is that up to me?

**A:** It's up to you. Claude Managed Agents, which is in beta, provides built-in tools, and Claude can use them autonomously while a session runs. The agent configuration decides which tools exist for that agent: you list them in the `tools` array when you create it. This Python SDK call gives an agent the built-in toolset:

```python
agent = client.beta.agents.create(
    name="Repo Helper",
    model="claude-opus-5-6",
    tools=[{"type": "agent_toolset_20260401"}],
)
```

To change what is available to the agent, change what `tools` specifies.